**Q: I'm a little worried here. We enabled the Compliance API for our Anthropic organization, and I'd hate for automated provisioning to flip it back off. Can that happen?**

Automated provisioning never disables an organization's compliance settings, so it won't be what turns your Compliance API off.

To turn the Compliance API off deliberately, you send a request to the Claude API's beta Update Compliance Settings endpoint, `POST /v1/organizations/compliance_settings`, with `state` set to `disabled`. Even that request isn't always accepted. If the organization has a feature that requires the Compliance API, it can be refused with HTTP 400 and the error code `compliance_api_in_use`, and the error message says which feature is involved.